**Troubleshooting TRES queries during balance validation**

The `tres-asset-balance-validation` skill, which ships in the TRES Finance plugin for Claude Code and checks TRES balances against DeBank, warns about several ways that TRES GraphQL queries go wrong.

**Fetching positions times out or exceeds token limits.** Check whether the `internalAccount` query includes the `positions` sub-field. It returns every historical snapshot, which can be 3000+ entries for one wallet, and the skill instructs Claude not to use it. The replacement is `getStatelessWalletsPositions`, which returns only current positions.

**`getStatelessWalletsPositions` comes back empty.** Check for a missing `application` parameter, the protocol filter. It appears under optional parameters, yet the skill warns that the query returns empty results when it is omitted and says to specify it every time. Example values are "lido", "ethena", "uniswap-v4", "morphoblue", "aave-v3", "verse", "merkl", "sablier", "stakewise", "quickswap", "steer" and "yieldnest".

**A batched positions query times out.** The skill combines several wallet+platform+application combinations in one query through GraphQL aliases such as `a1:` and `a2:`. Each batch should hold no more than about 6 aliases.

**Arithmetic on balances misbehaves.** The wallets-and-balances query requests `id`, `name`, `identifier`, `isExchange`, `platforms` and `balances` from `internalAccount { results { ... } }`. Within `balances` it asks for `amount`, `asset { symbol contract { identifier } }` and `fiatValue { value unitPrice fiatCurrency }`. That `amount` arrives as a string, not a number, and has to pass through `float()` before any calculation.